Finding out which permissions a role carries and finding out who belongs to a group are two separate reads in Admin API user management for Claude Enterprise. An Enterprise Admin API key does the first with `read:members`, the scope that also lists members and invites, and the second with `read:rbac_groups`. Each has a write partner: `write:members` for changes to members, their roles, and invites, and `write:rbac_groups` for changes to groups.